How much a tighter per-turn token limit lowers spend per attempt depends on the model. Going from 64,000 tokens down to 16,384 moved Claude Fable 5.2 from $19 to $6 USD and Claude Opus 5.5 from $4 to $3 USD, both at list prices. For Claude Fable 5.1, priced the way a customer is billed, the drop was $13 to $8 USD. Anthropic measured these costs in its internal repository-task benchmark of output caps.